**Four allowed runtime checks in the Anthropic SDK for PHP**

Four cases escape review objection: null-checking an optional value, checking a value that decides security or permissions, a tool runner parsing a model's tool input into the tool's declared type, and reading into a possibly non-object error body where that read would otherwise throw (the fields read still pass through as-is). Beyond these, an avoidable new runtime check of an API response or model tool input, or a type check of input the caller's types cover, is "Important". Being more idiomatic, more robust, or clearer about a value that would fail anyway doesn't justify it, says `REVIEW.md` in anthropics/anthropic-sdk-php.